**A moving company's bot and its hand-kept tool glossary**

Each time the quote assistant at a moving company gains a tool, a developer adds a matching paragraph to the system prompt: what the tool is called, what it takes, what it returns. She worries the model would not otherwise know the tools exist.

That prose can be deleted. On the Claude API, tool schemas already render into the request, so a system prompt that restates them only inflates the prefix, the opening part of the prompt sent with every call.

Timing deserves care, because the deletion edits `system`. It should go to new conversations only, where the application can arrange that. A conversation already in flight when the edit deploys pays for a restarted prompt cache, and on models that run the preserved-thinking check its history ends up with invalid thinking blocks.